**Q:** Anthropic Java SDK: my `JsonValue.Visitor` only overrides null and number. A string came in and it threw. Bug?

**A:** No, that's how the visitor is designed. `JsonValue.accept(...)` takes a visitor with one method per kind of value: `visitNull`, `visitBoolean`, `visitNumber`, `visitMissing`, `visitString`, `visitArray` and `visitObject`. Any of these that you leave unimplemented falls through to `visitDefault`, and the default `visitDefault` throws. A visitor like this one handles only two cases:

```java
String kind = value.accept(new JsonValue.Visitor<>() {
    @Override
    public String visitNull() {
        return "null";
    }

    @Override
    public String visitNumber(Number n) {
        return "number";
    }
});
```

To fix it, either add `visitString` along with any other types you expect, or override `visitDefault` so that unhandled types return a fallback instead of throwing.